Three Secrets turn up when a campground reservation service lists what its retired Claude connection left in Kubernetes: `mcp-tunnel`, `tunnel-connect` and `tunnel-setup`. The standard delete command names only the first two.

That command is meant to be edited. To delete the credentials of a Helm-installed MCP tunnel in Claude Enterprise, after the tunnel is archived, change `kubectl -n mcp-tunnel delete secret mcp-tunnel tunnel-connect` so that it names each Secret of the install, and then list what remains:

```bash
kubectl -n mcp-tunnel delete secret mcp-tunnel tunnel-connect tunnel-setup
kubectl -n mcp-tunnel get pods,secrets
```

The list should show nothing from this install. One exception applies on Argo CD, where renewal pods can stay. Names change when a connect token or your own certificate authority (CA) is replaced, so the developer works from the output of `kubectl -n mcp-tunnel get secrets`.